A security engineer at a health insurer has three items to review: reusable instruction files that analysts want to name after individual patients, a service that inspects requests, and a way to pull activity records.

In a Claude Enterprise organization with the unified HIPAA configuration, the Business Associate Agreement (BAA) treats each differently.

Skills are covered when an Owner has Skills on, but only for storage of skill files. Actions that skills drive aren't covered, and protected health information (PHI) must not go in skill names, which rules out the analysts' naming idea.

Inference hooks, found in Organization settings under Data and privacy > Inference hooks, are covered once an Owner has set them up. The endpoint that receives the requests isn't covered.

The Compliance API is covered for chat, local session, and cloud session records.